**Q: How does the Claude Code engine in Claude Desktop on 3P learn the proxy? Does it read the system settings?**

It doesn't read them. When a session starts, the app asks the OS which proxy applies to your inference endpoint. That endpoint is your gateway URL, or the provider endpoint for Google Cloud's Agent Platform, Amazon Bedrock or Microsoft Foundry. If the OS names a proxy, the app hands that one proxy to the engine (the agent) through environment variables, and the agent uses it for its own traffic. For a proxy at `http://proxy.example.com:8080`, the values are:

```
HTTPS_PROXY=http://proxy.example.com:8080
HTTP_PROXY=http://proxy.example.com:8080
NO_PROXY=localhost,127.0.0.1,::1,.local
```

Only `http://` and `https://` proxies are handed over; the app skips a SOCKS proxy.